# One bad policy entry no longer discards the rest in Claude Code

An administrator's single invalid entry used to cost every policy in the payload, with no message to say so. Claude Code 2.1.169, released on June 8, 2026, replaced that silent drop: the valid policies took effect, and the validation error was shown so the entry could be noticed. The change applied to Claude Code's remote-managed settings.